**A returning user hits a 404**

A student chats with a language-tutoring app, leaves for the afternoon, and types a new sentence on returning. The app sends just that sentence with a pointer to the last reply, and the Claude API answers 404.

The app is built on message threads, the Messages API beta (header `message-threads-2026-08-12`) that stores a conversation server-side for a short time. A 404 with `error_code` `thread_not_found` on a continue request means the API can't continue that thread.

The remedy is called a replay. Send the whole conversation, including the student's new message, as a new create request. Include `system` and `tools` again, and set:

```json
"thread": {"type": "create"}
```

Later turns continue from the `id` of the new response. A replay requires the full history, so the app should keep its own copy of the conversation.